**`generate-hmac.sh`**

`generate-hmac.sh` is the example that plugin-dev's MCP (Model Context Protocol) authentication reference offers for APIs requiring request signing. It takes a timestamp from `date -Iseconds`, signs it with `openssl` using SHA-256 and `SECRET_KEY`, and prints three JSON headers for a Claude Code plugin's server: `X-Timestamp`, `X-Signature` and `X-API-Key`.

```bash
#!/bin/bash
# generate-hmac.sh

TIMESTAMP=$(date -Iseconds)
SIGNATURE=$(echo -n "$TIMESTAMP" | openssl dgst -sha256 -hmac "$SECRET_KEY" | cut -d' ' -f2)

cat <<EOF
{
  "X-Timestamp": "$TIMESTAMP",
  "X-Signature": "$SIGNATURE",
  "X-API-Key": "$API_KEY"
}
EOF
```